"The smaller model flunked, so the one above it must be our real winner." That was the reasoning at a company producing daily crop-weather briefings with the Claude API, after a cheap configuration passed its eval narrowly on a single run.

The inference doesn't hold in a model × effort cost walk: a lower tier failing says nothing about whether the pass above it was real. A false pass is the expensive error. A lucky pass becomes the incumbent, sets the cost to beat (c*), and prunes the true winner, and the final confirm run catches the mistake only after the pruned cells are gone. A false fail is cheaper, since it sends the walk just one cell right, to higher effort. The briefing team should give its narrow pass a second run before letting it set c*.